Price, availability, brand, SKU and ratings are the product details that Claude may include when marking up a store's products with structured data, and each has to be true and visible. Ratings carry an added condition, which is that they come from real reviews on the page. This restriction appears in the catalog refresh guidance of the seo-ai-visibility skill, found in the small-business plugin in Anthropic's knowledge-work-plugins repository.